**Can I run `docker compose` and `ant` in one terminal with self-hosted Claude Managed Agents?**

*I exported the variables so `ant` reaches my local server, then ran `docker compose up` in that same shell. Now every turn fails. What did I break?*

The shell's variables leaked into the server. When `ANTHROPIC_BASE_URL` is `http://127.0.0.1:8400` and `ANTHROPIC_API_KEY` holds your server API key, `docker compose up` hands both values to the server container. The server then sends requests to itself where it should be calling the Claude API.

Use two terminals with the Compose stack: one for `docker compose` commands, where those variables are unset, and another for `ant`, where they are exported. To recover, go to the terminal without the variables and run:

```bash
docker compose up -d
```